**Troubleshooting Salesforce SOQL: questions and answers**

These answers rest on the Salesforce REST API reference in the salesforce plugin of Anthropic's claude-tag-plugins repository. SOQL is the language that `GET /query` executes.

*Why doesn't `SELECT *` work?*
SOQL field lists have no `*`. For exploration only, `FIELDS(STANDARD)`, `FIELDS(CUSTOM)` and `FIELDS(ALL)` expand to groups of fields.

*What does a `FIELDS(CUSTOM)` or `FIELDS(ALL)` query need?*
Its result set must be held to at most 200 rows, either with `LIMIT 200` or with an `Id IN (...)` list. That cap does not apply to `FIELDS(STANDARD)`.

*Which name belongs in a child subquery's `FROM`?*
The relationship name belongs there, and the object name does not. In `SELECT Id, (SELECT Id, Email FROM Contacts) FROM Account`, the plural `Contacts` is the relationship. Custom relationships take the form `ChildObjects__r`. A describe of the parent lists the names under `childRelationships[].relationshipName`. Such subqueries nest up to 5 levels, whereas older API versions allowed 1.

*Why would a query with `WITH SECURITY_ENFORCED` throw?*
That clause enforces field- and object-level security, so it throws when the user cannot see a field that the query references.

*What values does `USING SCOPE` take?*
It accepts `everything`, `mine`, `mine_and_my_groups`, `my_territory`, `team` and `delegated`.

*Is `FOR UPDATE` worth adding?*
Rarely, over REST. Its effect is to lock the returned rows for the transaction.

*How is an apostrophe written in a string literal?*
Escape it as `\'`. Likewise a backslash becomes `\\`, a percent sign `\%` and an underscore `\_`.

*Where did a deleted record go?*
Soft-deleted records (`IsDeleted=true`) and archived records appear in `GET /queryAll`, which otherwise matches `GET /query`.

*How can a slow query be diagnosed?*
`GET /query?explain=<soql>` returns the plan, with index usage, cost and cardinality.